# `coordinator` and `multiagent_20261001` side by side

The `multiagent` block of a Claude Managed Agents agent (beta) has a `type`, and the API accepts two values for it.

| Capability | `coordinator` | `multiagent_20261001` |
| --- | --- | --- |
| Delegate to subagents you list | Yes | Yes |
| Consult an advisor model | Yes, except on Amazon Bedrock | Yes |
| Start workflow runs | No | Yes |
| Define subagents itself | No | Yes |
| Claude API, Claude Platform on AWS, Claude Models on Google Cloud (Anthropic managed) | Beta, all models | Beta, all models |
| Amazon Bedrock | Beta, all models | Not available |

A workflow run executes a program that the agent writes to run many agents in the background. That ability and self-defined subagents are the reasons to pick the newer type.

**Crossing from left to right** is a single agent update that holds the whole block. Listed agents move into `subagents.predefined_agents` with their entries unchanged:

```json
{
  "multiagent": {
    "type": "multiagent_20261001",
    "subagents": {
      "type": "enabled",
      "predefined_agents": [
        { "type": "agent", "id": "agent_01J8XkN5uT3vHpLqRfWdY2" }
      ],
      "inline_agents": { "type": "disabled" }
    },
    "workflows": { "type": "disabled" }
  }
}
```

This block keeps both new abilities off. Without the two `disabled` entries, `workflows` and `subagents.inline_agents` default to enabled, and the agent can use them in new sessions. The block has no `advisor`, which suits an agent that had none; an agent with an advisor must send it here too.

Disabling `inline_agents` is valid above because an agent is listed. The same setting with no listed agents fails with a 400 error. An agent that has an advisor and shouldn't delegate uses `"subagents": {"type": "disabled"}` instead.